**A research agent whose history keeps swelling**

Turn after turn, a long-running Claude agent collects large search results, and its context cost climbs as they pile up. Letting the server trim that buildup is the job of context editing or compaction. A loop that ends after only a few turns doesn't justify either one, and neither does a task that will refer back to the material being removed. Budget for a side effect too: whatever follows an edit point loses its prompt cache match, and this happens on every edit.